Implied return in a discounted cash flow valuation is (Implied Price / Current Price) − 1. The implied price per share is equity value divided by diluted shares outstanding. Equity value in turn is enterprise value minus net debt, or plus net cash, and enterprise value is the sum of the present values of projected free cash flows plus the present value of terminal value. That chain is the enterprise-to-equity bridge prescribed by DCF Model Builder, the `dcf-model` skill in the model-builder plugin of anthropics/financial-services.